**Q: What does an MCP server get back from `sampling/createMessage` once tools are involved, and how does it know why generation stopped?**

SEP-1577 (Sampling With Tools, created 2025-09-30) updated the Model Context Protocol result type as follows:

```typescript
interface CreateMessageResult {
  _meta?: { [key: string]: unknown };
  content: AssistantMessageContent | AssistantMessageContent[]
  role: "assistant";
  stopReason?: "endTurn" | "stopSequence" | "toolUse" | "maxToken" | string
  [key: string]: unknown;
}
```

`AssistantMessageContent` means text, image, audio or `ToolUseContent`. Previously `content` was a single text, image or audio block, and `role` was the general `Role` type. `stopReason` used to be an open `string`, with only `endTurn` given as an example. It remains optional and still accepts other strings for compatibility. The SEP is Final and historical, so the current specification takes precedence.